**`decode-token error: this is a proxy session token`**

This message on a Claude Code self-hosted runner behind the self-hosted Agent Proxy is expected behavior:

```
decode-token error: this is a proxy session token
```

It appears because the session's token works only through the proxy. If a wrapper script or lifecycle hook needs the token's claims, register the runner directly with Anthropic and then start a new session. Direct registration requires direct Anthropic API access, which sessions can use without the proxy.